# Questions and answers on Claude Code display details

**What follows "Yes, clear context and" in the plan approval menu?**
With `showClearContextOnPlanAccept` set to `true`, the remainder of that option's label names the permission mode in which the session continues and reports how much context went to planning. With `false`, the default, the option is absent.

**What time is shown after "done" in "Cooked for 1m 6s · done 6:05 PM"?**
It is when the turn finished. Use `timeFormat` to change how the clock is written and `timeZone` to change its zone.

**Which program does the `spellcheck` setting use for the prompt input?**
The `checker` field accepts `"aspell"`, `"hunspell"`, `"ispell"`, or `"auto"`. The default, `"auto"`, takes the first of the three found on `PATH`. Alongside the Boolean `enabled`, `language` gives the checker a dictionary name and otherwise falls back to the checker's own dictionary.

**What can the `spellcheck` `color` field hold?**
A terminal color name, `#rrggbb`, `rgb(r,g,b)`, `ansi256(n)`, or `ansi:<name>`. Without it, the theme's error color is used.

**Can the spinner show only my tips while Claude works?**
Yes. Set `excludeDefault` to `true` inside `spinnerTipsOverride`, in user settings, managed settings, or the `--settings` flag. Should none of your tips load, say because the `tipsFile` is missing or every entry is invalid, the built-in rotation stays so that the spinner isn't empty.

**What happens when several settings files define `spinnerTipsOverride`?**
Tips from all of them are shown. For `tipsFile`, `label`, and `excludeDefault`, Claude Code looks at managed settings, `--settings`, and user settings, and takes each field from the highest-precedence one that sets it. `tipsFile` and `label` require v2.1.247 or later.